Putting an MCP server behind a tunnel in Claude Enterprise doesn't give it authentication, since the MCP tunnel doesn't authenticate to your MCP servers. Each server needs its own sign-in to prevent unauthorized use of its tools. You may also have to set up sign-in through the tunnel, so check whether that applies to your servers. The mechanism to require on every server is OAuth, implemented as the MCP authorization specification describes.